An @-mention in Claude Code, written as `@` followed by a path in the prompt, works on a directory. A developer can point Claude Code at a folder of components and ask a question about what it holds:

```
@src/components/ which components are missing tests?
```

A request like this can surface components that were overlooked. In an example post from the Claude Code champion kit, it turned up two untested components the engineer had forgotten about.